**What ends a saved GitHub sign-in in Claude Desktop**

After one approval in the browser, users of the local (built-in) GitHub connector stay signed in, even if GitHub gives the registered app expiring tokens, because Claude Desktop on third-party inference renews those itself. Reuse of the credential stops when it is revoked or when an admin edits any of four fields in the `managedMcpServers` entry: `scope`, `clientId`, `host`, or `name`. A user who wants it removed from the machine clicks **Disconnect** in connector settings. All of this describes the token from the OAuth device flow, which is kept encrypted on the device.